`prompts/06-post-parity.md`, the post-parity burndown prompt in Anthropic's Claude Code Migration Kit, specifies which model reviews the fixes to deferred-work markers. Reviewers run on `[reviewer model]`, a placeholder filled from the Model plan signed off at the migration's feasibility gate. If reviewers inherit the session's default model instead, the prompt counts that as a deviation, and Claude is told to log it.